**Three ways a pasted Slack ID gets rejected by the Claude Tag API**

A value like `C04ab9` has lowercase letters after its first character, a 33-character string is over the limit of 32, and an ID prefixed `slws_` opens with the wrong letter. Sent as Slack's own ID, each draws a `400` from the Claude Tag API, the beta that Claude Enterprise organizations use to manage Claude Tag in Slack. The check runs wherever Slack-issued IDs are accepted, both in query parameters and under `slack` in a request body.